Lena, a mobile developer, added a third-party ticket server to Claude Code and rarely uses it. One of its tools still takes up context from the start of every session, though her other Model Context Protocol (MCP) tools wait until they're needed.

The server's author marked that tool to load upfront by setting `"anthropic/alwaysLoad": true` in the tool's `_meta` object. When the user's configuration leaves `alwaysLoad` out, tools marked this way skip tool search, the feature that defers MCP tools and discovers them on demand.

Lena can override the author by adding this to the server's entry in her MCP configuration:

```json
"alwaysLoad": false
```

All of that server's tools then stay behind tool search, including the ones the author marked. This requires Claude Code v2.1.287 or later.